**Q: New to Cowork here. How do I actually hand Claude my contracts, and where do the results end up?**

For contract to ledger extraction in Claude Cowork, everything goes through one working folder. Drag in the executed contract PDFs, your revenue recognition (rev-rec) intake template and your accounting policy memo, then point Claude at that folder. An example layout:

```
Revenue / Intake / 2026-W17
  Northwind-MSA-executed.pdf
  Helio-order-form-3.pdf
  revrec-intake-template.xlsx
  asc606-policy.md
```

Claude reads each contract and writes two outputs back to the same folder: the intake sheet populated with ASC 606 fields, and the exception list of contracts to review before booking.